**Four mistaken beliefs about message threads on the Claude API**

A message thread lets each call after a conversation's first send only the new messages in place of the whole history. The claims below sound plausible and are wrong.

**"A thread makes prompt caching unnecessary."** The thread removes the repeated upload and stores no cache. The model still reads the complete conversation each time. Leave caching on, and evaluate the thread by what it adds on top, with both compared versions cached.

**"Any multi-call application benefits."** The fit is many calls over one history that grows only by appending. An application that reassembles its conversation history for each call gets no improvement from a thread.

**"Our code never sets `thread`, so we aren't using threads."** An SDK helper or a tool runner can add `thread` by itself. Reading the application code cannot settle the question; an outgoing request, inspected as it was sent, can.

**"The worst case is that the thread does nothing."** The worst case is a slowdown. A continue is a call that carries a thread forward with only its new messages. When a continue can't go on, the whole conversation is sent again, and that path takes longer than having no thread at all. An SDK helper may perform that resend, or drop the thread entirely, while the application code receives no error.

The last two beliefs compound each other: an application can have a thread it never asked for, and can lose that thread without being told.